**Is Anthropic's EFS read role limited to current objects, or does it get earlier versions too?**

It gets earlier versions too, but only in a few folders. In an Enterprise Frontier Safeguards (EFS) customer-held S3 bucket, `anthropic-efs-${RoleDigest}-read` (RoleDigest is the stack's 20-character naming value) holds `s3:GetObject` and `s3:GetObjectVersion` for reading, plus `s3:ListBucket` and `s3:ListBucketVersions` for listing.

All four are confined to `slab/`, `media/` and `slab-manifest/`, along with `safeguards-data/slab/`, `safeguards-data/media/` and `safeguards-data/slab-manifest/`. An `s3:prefix` condition applies that limit to the list calls. Folders such as `transcripts/` and `inventory/` are outside this role's policy. On the bucket's KMS key it has `kms:Decrypt` alone, usable only through Amazon S3.